**`clear_tool_uses_20250919` with Claude Sonnet 5.6**

`clear_tool_uses_20250919` is the context editing strategy that clears old tool results from a conversation. Claude 5.5 and earlier models get a warning before the clearing happens, but Claude Sonnet 5.6 gets none. It might therefore fetch the cleared results again. There is a second risk, shared by Claude Sonnet 5.5 and Claude Sonnet 5.6: both can make up values that were cleared. Developers should check that their agent keeps the results it needs.